**Q: Writing a research paper with a stack of source PDFs. I've been attaching them to each new Claude chat. Is there a more economical way?**

Add all your reference materials to a Claude project instead. Documents uploaded to a project are cached, and cached content counts less against your usage limits when it's reused. You can then ask multiple questions about those sources while using fewer messages than if you uploaded them each time. One caveat applies: caches expire after a period of inactivity, so when you return to the project after a long break, the first message counts that content in full again.